**Q: Java dev. I got a schema enforcement stop from Claude and went to `stop_details` for an explanation, but it's `Optional.empty()`. Is the SDK dropping something?**

Nothing is being dropped. When a structured outputs response stops with `schema_enforcement_failed`, which models later than Claude 5.5 can return when the output doesn't match your JSON schema, `stop_details` holds no value. The Claude API sends `null`. Java exposes that as `Optional.empty()`, Python as `None`, and Ruby as `nil`.

Base your handling on the stop reason itself. A non-streaming response has `stop_reason: "schema_enforcement_failed"`, and on a stream the `message_delta` event carries it. Amazon Bedrock is different: the request returns a 400 error, or the stream ends with an error.